Every request from a crossword-hint app started returning a 400 error once its conversations moved to Claude Haiku 5.5. The request builder was left as it was, including this setting:

```text
thinking: {"type": "enabled"}
```

That setting is the cause. Claude Haiku 5.5 is one of the models with preserved thinking (along with Claude Fable 5.2, Mythos 5.2, Fable 5.1, Mythos 5.1, Opus 5.6, Opus 5.5, Sonnet 5.6, and Sonnet 5.5), the feature that determines which earlier thinking blocks a model can use, and these models reject the `"enabled"` type. Send `"adaptive"` in its place:

```text
thinking: {"type": "adaptive"}
```

Omitting `thinking` entirely also gives adaptive thinking on these models. If any of the app's requests set `"disabled"` or `"between_tools"`, the developer should check which thinking types the new model accepts, since a type it doesn't accept causes a 400 error.